At a design studio, Priya is tired of helping each new hire encode a username and password for the studio's Claude Code plugin. The project-management service behind it now supports browser sign-in, and she wants to switch.

The plugin-dev toolkit's MCP authentication reference in anthropics/claude-plugins-official shows this as migrating a Model Context Protocol server from Basic Auth to OAuth. The old configuration carries a header:

```json
{
  "headers": {
    "Authorization": "Basic ${BASE64_CREDENTIALS}"
  }
}
```

The new one has only a type and a URL:

```json
{
  "type": "sse",
  "url": "https://mcp.example.com/sse"
}
```

No further auth settings are needed, because Claude Code handles the OAuth 2.0 flow for SSE and HTTP servers automatically. The reference lists four benefits: better security, no credential management, automatic token refresh and scoped permissions.